**Q: I assume every member of `sources` on `anthropic_beta_claude_tag_slack_workspace` is one object pointing at one level. Does that hold for `instructions` too?**

No. In that data source of the Anthropic Terraform provider, `sources` says which settings level each Claude Tag setting comes from, and `sources.instructions` is the exception in shape. It is an Attributes List, while `enabled`, `environment_id`, `guest_policy`, `model` and `reply_mode` are each single Attributes.

The list matches how instructions for Claude work: they add up, and the text of every settings level that sets them is joined, broadest first. So `sources.instructions` lists every level that contributes text, broadest first, in the same order in which the text is joined. When no level contributes any text, the list is empty.